The ordinary upgrade to a new release serves two starting points of a Claude Enterprise MCP tunnel, both on release 3.0.0 or later. The first has a page in **Organization settings > Tunnels** with a **Connect tokens** section, no **Beta** badge and no **Beta token**. The second was upgraded from alpha and still shows "Use connect tokens for this tunnel" or a **Beta token**, and it goes through the research preview upgrade checks first. A tunnel on a `3.0.0-alpha` release of the chart shows those same signs but uses the separate alpha release upgrade.